Fable and Mythos follow a matching pattern in their support for structured outputs, the stable Claude Platform feature that makes a response follow a JSON schema sent in the request. Both families are supported in three versions:

- Version 5: `claude-fable-5`, `claude-mythos-5`
- Version 5-1: `claude-fable-5-1`, `claude-mythos-5-1`
- Version 5-2: `claude-fable-5-2`, `claude-mythos-5-2`

Mythos has one further supported ID, `claude-mythos-preview`.